**`claude_tag_categories[]` and `claude_tag_user_ids[]`**

`claude_tag_categories[]` and `claude_tag_user_ids[]` filter Claude Tag (Claude in Slack) usage on `GET /v1/organizations/analytics/usage`, a beta Claude API endpoint. The first selects spend categories: `dm`, `engaged`, `monitoring`, `proactive` or `scheduled`. Usage with no category never matches. The second takes Slack user IDs such as `U0123ABCDEF`, not claude.ai user IDs. It never matches usage that is not Claude Tag, nor Claude Tag usage that is not attributed to a single user.

```
claude_tag_categories[]=dm&claude_tag_user_ids[]=U0123ABCDEF
```